**We run one Python service and one TypeScript service against Claude on Amazon Bedrock, and neither sets a region in code. Will they land in the same place?**

Only if the environment makes them agree, because the two `AnthropicBedrock` clients from Anthropic's SDKs look for a region differently.

Python checks `AWS_REGION` / `AWS_DEFAULT_REGION` first. Next it uses the region configured for your boto3 session or AWS profile, which includes `~/.aws/config`. When nothing resolves, it raises `ValueError`.

TypeScript reads `AWS_REGION`, and when that's absent it defaults to `us-east-1`. It doesn't read `~/.aws/config` for the region at all.

So a region stored only in `~/.aws/config` reaches the Python service, while the TypeScript one goes to `us-east-1`. Setting `AWS_REGION` covers both, or you can pass `aws_region` (Python) and `awsRegion` (TypeScript) to the constructors.